A founder building a writing tool wants one part of the system to greet requests and ask clarifying questions, and another part to do the actual drafting, sometimes producing several versions at once. He is looking for a working example of that division of labor.

Spiral by Every is one, as described in Anthropic's May 19, 2026 announcement. Spiral uses multiagent orchestration and outcomes in Claude Managed Agents to power the writing agent behind its API and CLI. Multiagent orchestration gives each agent its own model, prompt, and tools, and Spiral uses that to split roles. The lead agent runs on Haiku: it fields incoming requests, poses quick follow-up questions when needed, and then delegates the drafting. The drafting subagents run on Opus. When a user asks for multiple drafts, those subagents run in parallel.